**Five misconceptions about memory stores in self-hosted sandboxes**

These corrections apply to Claude Managed Agents (beta) when `EnvironmentWorker`, the Python, TypeScript or Go SDK worker, syncs memory stores to local directories.

**"The agent's local edit wins a conflict."** The store does. If a file changed both locally and remotely since the last sync, the next sync replaces the local file with the store's version and the worker logs a warning.

**"Read-only files cannot change on disk."** For a store attached with `access: "read_only"`, `write` and `edit` refuse changes under its directory, nothing from it is uploaded, and the memory-store endpoints reject writes made with the session's `secret`. `bash` is not blocked locally, though. Its edits never sync, and the next remote change overwrites them.

**"Removing a file locally removes it from the store at once."** With delete propagation at its default of `"enabled"` (Go's zero value `environments.MemorySyncDeletionsEnabled`), the deletion happens after a later sync confirms that the file is still missing. With `"disabled"` it never happens. Neither value alters uploads or downloads.

**"Deletes can only be tested by allowing them."** Setting `"log_only"` (Go: `environments.MemorySyncDeletionsLogOnly`) runs the same checks and merely logs what would be deleted, which makes it the way to audit before trusting `"enabled"`.

**"An empty sync interval means the default."** An interval of `None` in Python, `null` in TypeScript or a negative duration in Go switches memory support off entirely. Nothing is downloaded or synced, and the session runs without its stores while its system prompt goes on describing them. Reserve it for workers whose sessions never attach stores. When memory support is on, a session with stores whose work item lacks a `secret` fails instead of running memory-less.